A reviewer looking for the readable copy of a batched Claude prompt and its response, known as a Transcript, won't find one: batches have none, so the customer's team can't review them. Batched content also misses Zero Data Retention (ZDR), with Anthropic holding it outside the customer's bucket for as long as 29 days. These are the limits on the Batch API in a workspace that uses Enterprise Frontier Safeguards (EFS, in beta), and some organizations can't use that API in such a workspace at all. Either way, requests can go singly through the Messages API instead.